**Q: My code awaits the result of `subscriptions/listen` like any other MCP call. When does it complete?**

It has no natural completion result, because the subscription is long-lived. SEP-2575, the Final Model Context Protocol proposal created 2025-06-18, lists three ways it ends:

1. The client cancels it, by closing the SSE stream on HTTP or sending `notifications/cancelled` on STDIO.
2. The underlying connection closes, through an HTTP timeout, a TCP disconnect or a STDIO process exit.
3. The server tears it down, for example at shutdown.

To confirm that the subscription started, watch for `notifications/subscriptions/acknowledged`, which the server sends first. The SEP preserves the design as accepted, so verify details in the current MCP specification.